**Browsing, launching and downloading nf-core pipelines**

To see which pipelines are available, run `nf-core list`. To choose parameters for the rnaseq pipeline interactively, run `nf-core launch rnaseq`. To fetch that pipeline for offline use, run `nf-core download rnaseq -r 3.14.0`. All three commands belong to the nf-core tools, which are installed with `pip install nf-core`. The installation guide of the nextflow-development skill in Anthropic's bio-research plugin lists these tools and marks them as optional for a Nextflow setup.